**Three pull request operations, one choice for Claude**

Every extra tool on a Claude Managed Agents (beta) agent is another option to pick among, and closely related tools make the pick more ambiguous. Creating, reviewing and merging pull requests illustrate the point: as `create_pr`, `review_pr` and `merge_pr` they form three near neighbors. Claude finds a shorter list of more capable custom tools easier to navigate. The recommended design folds such operations into a single tool that takes an `action` parameter.